**Checking plan usage shares while working in VS Code**

Claude Code users on a Pro, Max, Ultra, Team, or Enterprise plan can view attribution shares and recommendations from the VS Code extension and switch between Day and Week with a toggle. One piece of the `/usage` breakdown is missing there: the Loops rows, which list heavy `/loop` and other session-scoped scheduled tasks, don't appear. In the extension, the place to open for the shares and suggested changes is the Account & usage dialog.